# Prompts, permissions and refusals: a comparison for Claude Desktop v5.1231.0

Claude Desktop v5.1231.0 (2026-11-10) changed several points at which the app asks, proceeds or declines.

| Action | Scope | What the release did |
|---|---|---|
| Opening a link to another website | Third-party deployments included | Removed the "Open external link" confirmation for most links |
| A scheduled Cowork task deleting files in one of its own folders | Third-party (3P) deployments | Added "Allow for 30 days" to the prompt |
| Starting a project's dev server in Auto or Bypass mode | Code sessions on Windows under an organization's configuration | Began asking first, as on macOS and Linux |
| Computer use pressing the Windows key with Tab, a number key or a symbol key | Windows | Required the "Use system shortcuts" permission |
| Opening a file type that installs or applies something at a double click | Windows file types | Refused the file |

Three rows need more detail.

The link confirmation stayed for certain links, including private IP addresses, host names ending in .local or .internal, punycode (xn--) host names, and email or phone links. An administrator has no setting that brings it back for other links.

After a person chose "Allow for 30 days", later runs of the task could delete in that folder without asking. The setting `mcpScheduledTaskApprovalLifetimeDays` controls the number of days, and `0` removes the option.

The refused file types were .msix and .appx packages with their bundles and encrypted forms, .msu, .ppkg, .xbap, .gadget and .sct files, and themes, styles and troubleshooter packs.